A `control-group` div is the unit for one parameter control in the algorithmic-art skill from the anthropics/skills repository. It contains a `<label>`, an `<input type="range">` slider with `id`, `min`, `max`, `step` and `value` attributes plus an `oninput` handler that calls `updateParam`, and a `<span class="value-display">` showing the value. The skill tells Claude to add as many of these divs as there are parameters.

```html
<div class="control-group">
    <label>Parameter Name</label>
    <input type="range" id="param" min="..." max="..." step="..." value="..." oninput="updateParam('param', this.value)">
    <span class="value-display" id="param-value">...</span>
</div>
```